Accepting the program terms and choosing where monthly Claude API credits go happen together, when a Claude Console organization is linked to a Claude plan. The path on claude.ai depends on the plan. For a Team plan it runs through **Organization settings > Billing**, and for Max or Ultra it runs through **Settings > Billing**. Either route leads to the **API credits** section, which holds the selection of the receiving organization. Only support can change that choice later.